**Q: Bedrock tells me the Claude model doesn't exist, but I'm sure I typed the ID correctly. Aren't all models available everywhere on AWS?**

They aren't. On Amazon Bedrock, not every model is available in every AWS region. If you request a model ID in a region that doesn't host that model, you get a cryptic error message saying the model doesn't exist, even when the ID has no typo in it.

Suppose, as an illustration, that Claude Sonnet is available in us-west-2 and you make your request from us-east-1. That request fails. In Python, check the `region_name` you passed when creating your boto3 client. You can also switch to an inference profile, which automatically routes your request to a region where the chosen model is actually hosted.